# Decision guide: does your self-hosted Claude Managed Agents upgrade need extra steps?

Use these checks before moving a self-hosted Claude Managed Agents deployment to a new release. The product is available only with access, which your Anthropic account team handles on request.

**Have you customized the deployment?** Any of these five customizations adds one step to every upgrade:

| Customization | Platform |
| --- | --- |
| Separate database role for migrations | Kubernetes or Docker Compose |
| Egress gateway | Kubernetes |
| Your own sandbox image | Kubernetes |
| Files API | Kubernetes |
| Agent identity | Docker Compose |

**Do migrations run under a different database role than the servers?** If so, tell the new release which role the servers use. On Kubernetes, that role goes in `migrate.grantTo` in the server values file. On Docker Compose, it goes in `store.migrate_grant_to` in `compose.config.yaml`. The servers need privileges on new tables, and without them they don't start.

**Are you on Kubernetes and leaving release 0.16.0 or earlier?** Then data is at stake. The upgrade can permanently delete the `/workspace` volumes that belong to sessions that were deleted or that were lost in a restore. If you want files from those volumes, copy them with your own Kubernetes tools while the old release still runs.

**When and where do you make the changes?** By default, finish the extra work while the old release is up, and put setting changes only in the new release's files. The instructions for a specific case can depart from this default, and then you follow those instructions.